Support for breakout rooms in the Zoom Meeting SDK's UI does not by itself settle whether code can create, open or close them. Programmatic control often needs the host or co-host role, a meeting that has breakout rooms enabled, and APIs supported by whichever web view type is being used, Client View or Component View. The feature is controlled by the host. These conditions make up the "Reality Check" in "Web Component View: Breakout Rooms (What's Possible)", a reference shipped with the partner-built Zoom plugin in the anthropics/knowledge-work-plugins repository.